A measurement specialist who has never written code needs charts that fit one particular clinic and asks whether she could adjust them herself. The International Rescue Committee (IRC) tested this question in its Claude pilot in Burkina Faso.

Kristy Crabtree, the IRC's global lead of technology for programs, told Anthropic the aim was to see whether the IRC could make a custom visualization template that someone with no coding or engineering experience, just a measurement specialist, could apply and modify at facility level. The idea was to change the visualization as one variable in the existing process. The IRC asked the Burkina Faso team for indicators, meaning the measures they commonly track, and worked on the template with them. The result was an HTML dashboard.